Two editors at a publishing house compare screens over lunch. Tomás no longer has to pick a mode when he opens Claude, while Ingrid, on the same company account, still does. Ingrid asks their administrator whether her account is broken.

The administrator checks her role first. Their Claude Enterprise organization received unified Claude, the experience that brings chat and Claude Cowork together, when Anthropic made it default-on for eligible existing Enterprise organizations. That change had an exception at the role level: Anthropic's changelog said that custom roles with unified Claude turned off "also don't get it today."

Ingrid is in a custom role where unified Claude was turned off, and Tomás is not. Her account is working as announced, because the new default did not reach custom roles with that setting off.